# Questions and answers: Bedrock, Foundry and Vertex keys in Claude Desktop

Claude Desktop managed configuration includes provider-specific inference keys. The MDM name, used in a plist or the registry, contains the provider's name. The JSON path, used in local-file or bootstrap remote configuration, does not.

**How do I tell Claude Desktop where the AWS CLI is for Bedrock?**
Set the string `inferenceBedrockAwsCliPath`. It first shipped in v1.13576.0 (2026-06-16), and its JSON location is `inference.awsEnv.awsCliPath`, outside the `credential` object.

**Where do Entra ID identifiers go for Foundry?**
Release v1.9255.0 (2026-05-26) added two strings. `inferenceFoundryTenantId` is the tenant ID, at `inference.credential.tenantId`. `inferenceFoundryClientId` is the client ID, at `inference.credential.clientId`.

**Which keys cover Vertex Workforce Identity?**
There are three from v1.10628.0 (2026-06-02): `inferenceVertexWorkforceAudience` for the audience (`inference.credential.audience`), `inferenceVertexWorkforceUserProject` for the billing project (`inference.credential.userProject`), and `inferenceVertexWorkforceOidc` for the OIDC identity provider (`inference.credential.oidc`). That last object has `issuer`, `authorizationUrl`, `tokenUrl`, `clientId`, `scopes` and an integer `redirectPort`.

**Is the Foundry `clientId` the same field as the Workforce Identity one?**
No. The two sit at different depths:

```json
{ "inference": { "credential": { "clientId": "<string>" } } }
```

```json
{ "inference": { "credential": { "oidc": { "clientId": "<string>" } } } }
```

The first is the Entra ID client ID for Foundry, and the second belongs to the OIDC object.

**Which key sets the sign-in session lifetime?**
The integer `inferenceSessionLifetimeSec`, added in v1.14271.0 (2026-06-18), does this. JSON writes it as `inference.sessionLifetimeSec`.